# Worked comparison: one screenshot request, two fallback modes

An agent on the Claude API sends large screenshots marked `"oversized_image": "error"` and uses async tools. The team wants server-side fallback (beta, header `server-side-fallback-2026-07-01`), which retries a safety classifier refusal on another model. The `fallbacks` field takes either a list of models or `"default"`, and the two treat this request differently.

| Concern | List of named models | `"default"` |
| --- | --- | --- |
| Oversized image | Checked up front against every listed model; the error's target size fits them all | A model that would resize the image is dropped |
| Async tools | Every listed model must support them | Models without support are skipped |
| Model choice | Yours | Selected by the refusal's category |
| Per-model settings | Set on each entry | No entry to set |

With a list, the team carries the compatibility work. If the agent later forces tool use, each listed model must accept that. If it adds mid-conversation changes or per-message effort, each must support `system` messages, which rules out Claude Sonnet 5. Claude Opus 4.8 ignores per-message effort without an error.

With `"default"`, the team accepts routing that Anthropic sets per model and can change. There is a single level, so a refusal from the selected model is the response. The original refusal also stands when the category has no recommended model or is excluded from server-side fallback. Models the team can't access are removed silently, and if none remains for the category, the refusal stands again. A requested model with no fallback models runs alone.

The team chooses a list, because one resize to the error's target size suits every named model.